**Which prompt produced the best score?**

After nine rounds of editing a Claude-powered app's system prompt and re-scoring it on a fixed eval, round 5 turns out to be the strongest. With diffs alone, viewing that prompt would mean applying a chain of patches in sequence. Eval hill-climbing removes that work by saving the entire edited file after every change, alongside the round's diff, in the round's `vN/` folder. That saved copy, whether of a system prompt, skill file or other artifact, is the round's snapshot.